Whether the student, the educator or the system holds control over AI use is a question the Claude Academy course AI Fluency for K-12 Educators files under student agency. The matter of who gains from AI, and who could be left out for lack of access or resources, goes under equity of access. Weighing AI systems' scale, compute demand and energy use in an ethical decision belongs to environmental impact. Educators can pick any of these as the concern they examine in the ethics lesson.